**I keep hunting for where chat, captions and breakout rooms live in the Zoom Video SDK for Web. Is there a map?**

Each feature has its own specialized client, obtained from the main VideoClient (`client`). The partner-built Zoom plugin's video-sdk/web skill, in Anthropic's knowledge-work-plugins repository, lists eight. `client.getMediaStream()` covers video, audio, screen share and devices. `client.getChatClient()` sends and receives messages, while `client.getCommandClient()` carries custom commands such as reactions. Cloud recording runs through `client.getRecordingClient()`, and live captions through `client.getLiveTranscriptionClient()`. For RTMP streaming, call `client.getLiveStreamClient()`. Breakout rooms are called subsessions in this SDK and come from `client.getSubsessionClient()`, and the collaborative whiteboard comes from `client.getWhiteboardClient()`. One ordering rule applies to the stream: `getMediaStream()` returns `undefined` if called before `join()` completes.